**"Not a string" stops meaning "an array" for beta messages in the TypeScript SDK v1 (Claude API)**

Before v1 of `@anthropic-ai/sdk`, excluding the string case was enough to map over a beta message's blocks. In v1 (API version `2026-10-21`) the `content` of a `BetaMessageParam` has another possibility, `undefined`, so the test has to change:

```typescript
// Before v1
const types =
  typeof message.content === "string" ? [] : message.content.map((block) => block.type);

// v1
const types = Array.isArray(message.content) ? message.content.map((block) => block.type) : [];
```

Type annotations are affected too, because indexing with `BetaMessageParam["content"]` brings `undefined` along. User and assistant content has a dedicated type, `BetaMessageContentParam`.